**Sign-in errors on a `gateway_api_format: anthropic` gateway**

With `gateway_api_format: anthropic`, model discovery can stop sign-in to the Claude for M365 Office add-ins with an error in two ways. The first needs two conditions together: no listed model works, and a test request fails for a reason that applies to the whole account, such as a 401 status, a budget limit, or a server error. The second is a failure of `GET /v1/models`, the LLM gateway endpoint that lists models. In that second case, the user can't enter a model ID.